**So the idea is to prototype a map in Claude first and then move it to Claude Code, right?**

Yes, that is the workflow the Mapbox connector's listing in the Claude marketplace suggests. The first step happens in Claude, where you explore an idea on an interactive map built from live Mapbox data. When you want to go further, you take the idea to Claude Code and turn it into, in the listing's words, "something you can run, share and launch." A store locator, one of the builds the listing names, could follow this path: explored as an interactive map in Claude and then developed in Claude Code.